**Who runs the tools when Claude's code calls them**

Even when Claude writes code that calls a developer's tools from the code execution environment, the developer's application remains the place where those tools execute. The application runs them and sends the output back through the Claude API. In a Claude Cookbook example published November 24, 2025, a Python agent loop on `claude-sonnet-4-6` ran `get_team_members` and `get_expenses` locally after the generated code requested them, then replied like this:

```python
messages.append({"role": "user", "content": tool_results})
```

The signal for this work in programmatic tool calling (PTC) is a response whose stop reason is `tool_use`.